Mei handles billing questions, and her replies tend to wander, with the actual answer landing in the fourth paragraph. She is looking for a fixed shape to follow.

For most customer communications, the /draft-response skill in Anthropic's customer-support plugin (anthropics/knowledge-work-plugins) prescribes four parts. Acknowledgment / Context takes 1-2 sentences and shows understanding of what the customer said, asked or is experiencing. The Core Message takes 1-3 paragraphs and delivers the main information, answer or update in concrete terms. Next Steps takes 1-3 bullets covering what the sender will do and by when, what the customer needs to do if anything, and when they will hear from the sender next. The Closing is 1 sentence, a warm but professional sign-off that reinforces availability. In this structure, Mei's answer would arrive after at most two opening sentences.